**`organization_id` on List Plugins**

`organization_id` is a query parameter of List Plugins (`GET /v1/organizations/plugins`) in the Claude API, an endpoint for Claude Enterprise organizations without HIPAA readiness enabled. With a `read:org_audit` or `read:compliance_org_data` key created for all of a parent organization's linked organizations, it selects a child organization to read instead of the organization the key was created in. The value is the child's UUID or its `org_`-prefixed ID. Any other key may pass only its own organization's ID. A key with no organization of its own must always pass it.

```bash
curl "https://api.anthropic.com/v1/organizations/plugins?organization_id=$ORG_ID" \
    -H 'anthropic-version: 2026-10-21' \
    -H "Authorization: Bearer $ANTHROPIC_API_KEY"
```